Declaring plugins in Claude Code involves two separate questions, and each has its own settings key. To say which marketplaces ought to be available, settings use `extraKnownMarketplaces`. To say which individual plugins ought to be switched on, settings use `enabledPlugins`. Together they form the declared stage of plugin loading, which comes before Claude Code fetches anything under `~/.claude/plugins/` and before a session loads the result.